**Q: My understanding is that the claude-for-legal privacy plugin asks whether GDPR applies instead of adding it by default. Correct?**

Correct. Among the failure modes listed in the privacy-legal plugin's cold-start-interview skill, which builds a team's practice profile through an interview, the first is "Don't assume GDPR applies." The skill observes that lots of US-only B2B companies are told they "should probably care about GDPR". For that reason it directs Claude to ask whether the company actually has EU data subjects. The profile template follows the same approach, since its regulatory footprint field is meant to list only what applies.